Moving a customer-owned storage script from cURL to the `ant` CLI or an Anthropic SDK removes most header handling. For Google Cloud Storage setup through the Claude Platform Admin API (Enterprise Frontier Safeguards, beta), these tools attach `anthropic-version` and your credential themselves. Whether they attach `anthropic-beta: efs-2026-10-01` depends on the request. You still supply that value on workspace requests that set `inference_data_privacy`, while it is automatic on calls about Anthropic's record of your bucket, which are called External Storage requests.